**Binding a message channel to an MCP server in Claude Code**

To attach a plugin's message channel to one of its MCP servers, copy that server's key from `mcpServers` into `server`, the only required field. The configuration dialog's title shows the server name unless `displayName` supplies another. Settings to collect from the user go in an optional `userConfig`, shaped like the manifest's top-level one, and what the user saves fills `${user_config.KEY}` references in the server's `env`. Together these fields make up a strict object, one entry in the manifest's `channels` array:

```json
{ "server": "telegram", "displayName": "Telegram" }
```